The operator of a law firm's self-hosted Claude Managed Agents deployment reports that all tests passed, and the authorization server's administrator is tempted to call the document-search integration finished.

Those tests cover only part of accepting workload authorization grants, the JWTs that the deployment signs and trades for access tokens. The operator's tests try just two of the authorization server's checks. They exercise the `agent_id` check, expecting `invalid_grant`, and the `scope` check, expecting `invalid_scope`.

The rest are untested, including the signature, `typ`, `aud`, `exp`, `jti`, and `resource` checks, and the administrator confirms them in the server's configuration. For signatures the required outcome is specific: a self-signed grant must fail on its signature, and so must a self-signed client assertion. A rejection for some other reason doesn't show that the signature check works.